**Q: Which identities can a workload use to authenticate to the Claude Platform without an API key?**

Under Workload Identity Federation (WIF), which replaces static API keys with short-lived credentials, a workload authenticates to the Claude Platform with an identity it already has. Anthropic names these:

- an AWS IAM role
- a GCP or Kubernetes service account
- an Azure managed identity
- a GitHub Actions token
- Okta
- other OIDC-compliant providers

The list is open-ended, because WIF is compatible with any OIDC-compliant identity provider. A job running in GitHub Actions, for instance, uses its GitHub Actions token, while a workload on AWS uses its IAM role.